A finance director is drafting a budget memo and needs a dollar figure for what automated expense paperwork might be worth, ideally at the scale of one team. Anthropic's case study on Brex, which uses Claude in Amazon Bedrock, reports two scales. Across all customers, Brex users collectively save $56.5 million in salary costs annually. For an individual finance team, auto-generated receipts and documentation save an average of $21,500 in salary costs and 204 hours per year. The per-team average is the closer match for her memo, since the $56.5 million is a total across Brex's whole customer base. She should also note that the $21,500 and 204 hours are averages, and that the study attributes them specifically to auto-generated receipts and documentation.